Getting APIs to meet enterprise security standards before deployment is the outcome that one Claude marketplace listing claims for its plugin. The mechanism it gives is a cycle of four stages, audit->scan->remediate->validate, which supplies continuous guardrails for API security. Those guardrails are intended for workflows in which development is AI-assisted. The Claude Code plugin built around this loop is called 42Crunch API Security Testing.